A consultant is planning a tool that works with the user roles assigned to people in a client's Zoom account. Before designing it, he wants to know how many permission options exist and how they differ.

Zoom's classic OAuth scopes, the named permissions an app requests, include a Role category with three entries. The classic scopes reference in the Zoom plugin's oauth skill (anthropics/knowledge-work-plugins) describes them as follows:

- `role:master`: "View and manage sub account user roles"
- `role:read:admin`: "View all user roles"
- `role:write:admin`: "View and manage all user roles"

The choice turns on two questions. If the tool only looks at roles, `role:read:admin` fits. If it changes them, the candidates are `role:write:admin`, which concerns all user roles, and `role:master`, which concerns the user roles of sub accounts.